**Q: I'm new to the Claude Agent SDK and using TypeScript. It's telling me `option can't be sent to Claude Code`. Do I have to reinstall something?**

A reinstall isn't the fix for this one. The message `option can't be sent to Claude Code` in the TypeScript Agent SDK is about your configuration, specifically one of the settings in `Options`, the SDK's set of configuration options.

Read the full text of the error, because it names the option at fault. Find where your code sets that option, compare it with the `Options` reference for the TypeScript SDK, and correct it.